`is_error: true` is how an application reports a failed call of the Claude API's browser toolset (`browser_toolset_20260801`) when handling calls itself. The failed call's `tool_result` gets that flag along with a description of the failure, and execution halts at that point. Calls that come later in the same turn aren't run, yet each still receives an answer with `is_error: true` and exactly this text:

```
Not executed: an earlier action in this turn failed.
```